Lena maintains servers for a market research firm. She is reviewing a long install script for a Zoom meeting program on Ubuntu and wants to separate the packages that are mandatory from the ones that are only advised.

The partner-built Zoom plugin in anthropics/knowledge-work-plugins makes this distinction in its Linux reference for the Zoom Meeting SDK. For Ubuntu 22/23, it labels seven packages "Optional but recommended":

```bash
apt-get install -y --no-install-recommends --no-install-suggests \
    libdbus-1-3 \
    libglib2.0-0 \
    libgbm1 \
    libxfixes3 \
    libgl1 \
    libdrm2 \
    libgssapi-krb5-2
```

This group is separate from the X11/XCB libraries, such as `libx11-xcb1`, which the reference marks as required by the SDK. Lena can record the seven packages above as recommended rather than required, and keeping them in the script follows the reference's advice.